# Worked Example: Handling a Recording Webhook from Zoom

A developer working with the partner-built Zoom plugin for Claude (in anthropics/knowledge-work-plugins) wants an app to react when a cloud recording becomes available.

**Finding the reference.** "recording completed webhook" is one of the five trigger phrases of the plugin's `setup-zoom-webhooks` skill. The other four are "zoom webhook", "webhook signature", "x-zm-signature" and "event subscription".

**Picking the event.** In the skill's table of common events, `recording.completed` means that a cloud recording is ready. Had the goal been to respond to newly added users, the event would have been `user.created`.

**Reading the request.** A request reaches the skill's Express.js handler at `POST /webhook`. Before looking at the event, the handler reads two headers, because verification depends on both:

```javascript
const signature = req.headers['x-zm-signature'];
const timestamp = req.headers['x-zm-request-timestamp'];
```

The first holds the signature and the second holds the timestamp. The handler computes its own `hash` from the timestamp, the body and the webhook secret.

**Outcome A: the signature does not match.** The handler returns early with HTTP 401, and the event is never handled.

```javascript
if (signature !== `v0=${hash}`) {
  return res.status(401).send('Invalid signature');
}
```

**Outcome B: the signature matches.** The handler extracts `event` and `payload` from the JSON body, logs the event and replies with HTTP 200.

```javascript
const { event, payload } = req.body;
console.log(`Received: ${event}`);

res.status(200).send();
```

For this developer's event, the log line reads `Received: recording.completed`.